**Parent organization keys, HIPAA readiness and Claude Academy enrollments**

An organization with HIPAA readiness enabled can't list Claude Academy enrollments through the Admin API, and no change to the request helps. A key for a parent organization fails too, but that case is fixable: create the key in claude.ai inside the organization whose enrollments you're after. The response doesn't distinguish these situations, so investigate both whenever `GET /v1/organizations/academy/enrollments` answers with 404.